**`max_list_cost`, `maxListCost` and `MaxListCost`: replacing a session's cap**

`max_list_cost` (spelled `maxListCost` in Java and PHP, and `MaxListCost` in C# and Go) is the budget cap of a Claude Managed Agents (beta) session, given in cents, so "500" is $5. On a session that currently has a budget, an update can replace it with a higher value or a lower one. The constraint is that the replacement must be strictly greater than the session's consumed list cost. A value that merely equals the consumed amount isn't accepted.